`actor_sub` is not present in every agent identity token that a self-hosted Claude Managed Agents server signs. With single sign-on the claim names the caller that created the session, but tokens such as these can lack it:

- the token of a tool listing
- the token of a subagent's call
- every token of a session that the server API key created

When an MCP server's or gateway's rule depends on the caller, it should refuse a tool call without `actor_sub`.